**How to connect Breezing to Claude**

Breezing is crypto accounting software with a connector in the Claude marketplace. The connector authenticates with a Breezing API key, a credential that the user generates inside Breezing and hands to Claude during setup.

*Steps*

1. Sign in to Breezing.
2. Create an API key under Company settings.
3. Add the Breezing connector in Claude.
4. Paste the key on the authorization page.

Documentation for the connector is at https://learn.breezing.io/mcp/introduction.

*How the key is scoped*

The key determines what the connector can reach. It is scoped to the companies that the user chooses, and each of those companies carries its own permission, either read or write. A firm that keeps books for two companies in Breezing could, for example, grant write permission on one and read permission on the other. The key can be revoked at any time.

*What to expect once connected*

Claude receives the same Public API that the team uses behind the Breezing dashboard. A simple first request is a listing, since Claude can list companies, wallets, transactions, balances, contacts, rules, reports and tasks through the connector.

Requests that alter data include a confirmation step. Breezing's marketplace listing says that every tool that changes data is flagged, so Claude asks the user to confirm before it writes. Two controls therefore apply to a change: the per-company permission attached to the API key, and the confirmation that the listing says precedes a write.